**Q: I keep seeing tool names starting with `coeff_`. Those all belong to Coefficient SuperAgent, right? Which ones cover data sources and showing results?**

Right: every tool that Coefficient SuperAgent lists in the Claude marketplace begins with `coeff_`. SuperAgent answers questions about a company's business data, and its data source and query tools include these five:

- `coeff_connect_data_source`
- `coeff_describe_data_source`
- `coeff_list_data_sources`
- `coeff_query`
- `coeff_fetch`

For display, it has four tools that match its output formats of charts, data tables and dashboards:

- `coeff_show_chart`
- `coeff_show_data_table`
- `coeff_list_dashboards`
- `coeff_open_dashboard`